The return value of `client.beta().agents().update(...)` in the Java SDK is the updated Claude Managed Agents agent. An agent is versioned, and an update that changes it creates a new version. Calling `.version()` on the object returned by this beta method gives that new version. In the example, `agent` is the agent as it stood before the update.

```java
import com.anthropic.models.beta.agents.AgentUpdateParams;

var updatedAgent = client.beta().agents().update(agent.id(), AgentUpdateParams.builder()
    .version(agent.version())
    .system("You are a helpful coding agent. Always write tests.")
    .build());
System.out.println("New version: " + updatedAgent.version());
```